If the **New** button is missing when you try to create a Claude Code self-hosted environment, the feature may not be enabled for your organization yet. The button appears on the **Cloud environments** admin page (https://claude.ai/admin-settings/cloud-environments) only after someone with the Owner role switches on **Allow self-hosted environments** on that same page. These environments execute cloud sessions on the organization's own infrastructure and are a public beta for Team and Enterprise plans.